The records system was upgraded over the weekend, and on Monday an integration analyst finds that three data feeds have stopped working. Carta Healthcare, which uses Claude for clinical data abstraction (extracting registry answers from medical records), wanted to avoid this kind of failure. In Anthropic's case study, Andrew Crowder, Carta's Vice President of Engineering and CISO, said that hospital information systems are very complex, and that traditional data extraction and integration workflows inside hospitals "are notoriously brittle, vary widely from system to system, and often break when electronic medical records are upgraded." He described the requirement this way: "We needed an approach that insulated us from these inconsistencies and allowed us to deliver value without being tied to fragile, site-specific processes."